**Q: Can a Claude API skill eval report show tool calls rendered inside the transcript, so I'm not opening JSON traces one by one?**

It can with the full viewer, `build-report.mjs`. That builder gives you click-through transcripts with rendered tool calls and attachments, a sortable per-case table with every metric's score and side-channel columns, per-round diffs, and trend charts.

Availability is the catch. Neither `build-report.mjs` nor its `lib/` is extracted with the skill, so it is usually absent. In that case `build-report-lite.mjs` runs, and it links to each trace file without inlining transcripts. The full viewer counts as available only when it sits beside the lite builder in the extracted skill directory; a copy from any other location must not be run.